**Q: Inputs for the browser `find` action in the Claude Messages API?**

There are two, defined by the `BrowserFindInput` object. The required field is `query`, a string containing a natural-language description of the element or elements to find. The optional field is `tab_id`, a string or null, which names the tab to act on and defaults to the active tab when omitted.

A minimal input contains only the description:

```json
{
  "query": "add to cart button"
}
```

This object goes in the `input` field of a `BrowserFindToolUseBlock`, the tool use block that has `name: "find"` and `toolset_name: "browser"`. The action returns up to 20 matching elements with references.